The date December 2, 2025 (12/2/25) matters when checking which Claude Enterprise features fall under Anthropic's Business Associate Agreement (BAA): versions of the agreement accepted after that day cover a set of features as Eligible Services. A Primary Owner must have turned on HIPAA compliance and accepted the BAA for the organization. Four of the features covered on those terms are Research, Web Search, Voice, and Chat.